**The `async` field on command hooks**

`"async": true` tells Claude Code to run a hook in the background while Claude continues working. Without it, hooks on most events block Claude's execution until they complete. The setting suits long-running tasks like deployments, test suites, or external API calls. It is available only on hooks with `type: "command"`, the kind that runs a shell command.

```json
{
  "type": "command",
  "command": "/path/to/run-tests.sh",
  "async": true
}
```